**Side effects of turning on the egress proxy in self-hosted Claude Managed Agents? And is it already running?**

It isn't running unless you enabled it. The egress gateway, `cma-egress`, ships in the release archive and is off by default. It is a proxy that sits between your sandboxes and the internet.

Enabling it puts two limits on sandbox networking:

- The gateway becomes the only route from a sandbox to the internet.
- The gateway connects only to the hosts in the server's `egress.allowed_hostnames` setting.

Together, these mean that a sandbox can't reach an internet host that is missing from that list. Fill in `egress.allowed_hostnames` as part of switching the gateway on.